`find_one_by.roles`, in the Anthropic Terraform provider's `anthropic_organization_user` data source, is a List of String that filters to items whose `role` equals one of the supplied values. The filter is repeatable, and its values are OR'ed together, so equalling any single value is enough for a match. An empty list matches nothing.

```hcl
data "anthropic_organization_user" "example" {
  find_one_by = {
    roles = ["admin", "billing"]
  }
}
```

Here an item passes the filter when its `role` is `admin` or `billing`.